Following a teammate's tip, QA analyst Fatima set Claude Code's waiting time to zero to switch it off. Since then nothing works: each request she sends, however small, ends in the same timeout.

When every request in Claude Code fails with `Request timed out` and `API_TIMEOUT_MS` is set to `0`, the first check is the installed version:

```bash
claude --version
```

On a version before v2.1.305, there are two fixes. Fatima can update Claude Code, or she can give the variable a positive value in milliseconds, such as its default of 10 minutes:

```bash
export API_TIMEOUT_MS=600000
```

If she updates and keeps `0`, the request timeout is off, but the first-byte deadline and the body idle timeout stay on. A non-streaming attempt also keeps its 300-second limit in a local session.